Before rolling a Python agent out to forty x64 Windows desktops, Arjun notices that some machines already have npm's `claude.cmd` wrapper on their `PATH`. Having heard that batch scripts get rejected, he worries that those machines will fail.

The Python Claude Agent SDK picks the Claude Code CLI on Windows in a fixed order. The bundled CLI comes first, and the Windows x64 wheel of `claude-agent-sdk` includes a `claude.exe`. Next comes any native `claude.exe` the SDK can discover. A batch shim such as `claude.cmd` is only the last fallback. Most Windows installs therefore never meet the `Refusing to execute batch script` error, and Arjun's desktops will use the bundled executable once the wheel is installed.

This ordering depends on discovery, which the SDK skips while `ClaudeAgentOptions(cli_path=...)` is set. Setting `cli_path` to a `.bat` or `.cmd` file still triggers the refusal.